**I track thread age carefully, so I'd like to skip error handling when the thread is fresh. Can a late async result still fail then?**

It can, so keep the handler. On a Claude Messages API message thread, a continue request that sends an async tool result can return a 404 error with the code `thread_not_found`, even on a thread that you have just used. Age isn't the only cause: some threads don't accept late results at all, and this error is the only thing that tells you so. Treat every late-result send as one that might return it. To recover, replay the conversation from your own copy in a new create request that includes the result.